**Conditional details (Agent Skills)**

Conditional details is a pattern for Agent Skills in which the main file, `SKILL.md`, shows basic content and links to advanced content. A DOCX Skill illustrates it: the advice for simple edits appears inline, while tracked changes and OOXML details live in other files. Claude reads `REDLINING.md` or `OOXML.md` only when the user needs those features.

```markdown
# DOCX Processing

## Creating documents

Use docx-js for new documents. See [DOCX-JS.md](DOCX-JS.md).

## Editing documents

For simple edits, modify the XML directly.

**For tracked changes**: See [REDLINING.md](REDLINING.md)
**For OOXML details**: See [OOXML.md](OOXML.md)
```